About one minute, up to 90 minutes, and 30 seconds are the timings that matter after a failed gateway token refresh in Claude for Excel, PowerPoint, Word or Outlook. The add-in waits around a minute before trying again, then spaces attempts further apart, up to 90 minutes, until one works. In the meantime, each message a user sends triggers an extra call first, limited to one per 30 seconds. All of these calls go to the bootstrap endpoint, the source of the add-in's LLM gateway configuration.